**Briefing: Debugging With Claude Code at Three Anthropic Teams**

**Scope.** This briefing covers debugging practices that Anthropic reported on July 24, 2025, in "How Anthropic teams use Claude Code." All time figures are Anthropic's own.

**Data Infrastructure: a Kubernetes outage.** When Kubernetes clusters stopped scheduling pods, the team gave Claude Code screenshots of its dashboards. Claude led them menu-by-menu through Google Cloud's UI until they located the cause, pod IP address exhaustion, meaning that no IP addresses remained for new pods. It then supplied the exact commands to create a new IP pool and add it to the cluster. Anthropic put the saving at 20 minutes during the outage.

**Security Engineering: incidents and runbooks.** During incidents, this team fed Claude Code stack traces and documentation so that it could trace control flow through the codebase. Problems that typically took 10-15 minutes of manual scanning were resolved 3x as quickly. The team also had Claude ingest multiple documentation sources and produce markdown runbooks and troubleshooting guides. Those condensed documents then served as context for debugging real production issues, an approach Anthropic said was often more efficient than searching full knowledge bases.

**Product Engineering: bugs in unfamiliar code.** Members of this team called Claude Code their "first stop" for any programming task, asking it which files to examine for a bug fix, a feature or an analysis. Faced with a codebase they did not know, they asked, "Can you fix this bug? This is the behavior I'm seeing," and reviewed the proposed solution without relying on other engineering teams for assistance.

**Inputs compared.** Data Infrastructure supplied screenshots, Security Engineering supplied stack traces and documentation, and Product Engineering supplied a description of the behavior it observed.